**`connector_request_blocks.retrieve` and `.list` (Anthropic Python SDK, beta)**

`retrieve` and `list` are the read methods of `client.beta.organization.connector_request_blocks`, the Anthropic Python SDK's beta resource for an organization's connector request blocks. `retrieve(directory_connector_id, **params)` calls GET /v1/organizations/connector_request_blocks/{directory_connector_id} and returns a `BetaConnectorRequestBlock`. `list(**params)` calls GET /v1/organizations/connector_request_blocks and returns a `SyncPageCursor[BetaConnectorRequestBlock]`, a page of blocks. The code assumes an SDK client named `client`.

```python
block = client.beta.organization.connector_request_blocks.retrieve(directory_connector_id)
page = client.beta.organization.connector_request_blocks.list()
```